**Since the MCP tunnel has its own token and certificate, my agent is already logged in to the MCP server behind it, right?**

No. An MCP tunnel (research preview on Claude Platform) carries traffic to the upstream MCP server without authenticating to it. A server that requires OAuth or a bearer token needs its own credential, stored in a vault.

While creating the Claude Managed Agents session in the Claude Console, click **Connect** on the server's card and save a credential in a vault. If the card shows **Needs vault**, go to **Credential vaults** and add a vault holding a credential for the card's **Resolves to** URL, such as `https://wiki.abcd1234.tunnel.anthropic.com/mcp`. When the server requires no authentication, you can ignore **Connect** and **Needs vault**.